**Security posture `status` vs activity `status`: the values differ. What maps to what?**

The Compliance API uses separate vocabularies for the Security posture endpoint's response and for attestation activities in the Activity Feed, so string equality won't work. While the attestation is in effect, the pairs are:

| Response `status` | Activity `status` |
| --- | --- |
| `attested_completed` | `completed` |
| `attested_accepted_risk` | `accepted_risk` |
| `failed_check_accepted_risk` | `accepted_risk` |

Two response values thus lead to `accepted_risk`. The activity value `control_failed` has no partner at all: no response status pairs with it, so leave it out of your mapping.